A conference organizer is planning a panel on trust in financial AI and wants a statement from an AI developer about what banks and funds need. He also needs the speaker's exact title for the program notes.

Belinda Neal, Managing Director, Financial Services, at Anthropic, made such a statement in Anthropic's August 6, 2026 article about the digital risk analyst it was co-developing with the investment firm Millennium. "Financial services requires AI that people can trust in complex, demanding environments," she said. Neal noted that Millennium has been an early adopter of Claude and Claude Code. She added that Anthropic's work with Millennium's risk teams "will show how AI can inform the analysis that risk managers at Millennium make every day." That last claim looks forward, so the organizer should present it as her expectation and not as a reported result.